**How to toggle an orchestration mode with system messages (Python, Claude API)**

An orchestration mode is a session-level setting under which the model fans substantive tasks out to parallel subagents through a tool named Workflow. To turn it on and off, send mid-conversation system messages and leave the top-level `system` field alone. Since that field stays identical across the session, the cached prompt prefix survives every toggle. Confirm first that your model and platform support mid-conversation system messages.

Define three messages, as Anthropic's Python example does:

```python
TURNS_BETWEEN_REFRESHERS = 10

MODE_ENTER = (
    "Orchestration mode is on: optimize for the most exhaustive, correct answer rather than "
    "the fastest one. Use the Workflow tool on every substantive task, sized to the problem's "
    "natural decomposition rather than the maximum the tool allows. See the Workflow tool's "
    "description for standing consent, granularity guidance, and quality patterns. Work solo "
    "only on conversational or trivial turns."
)
MODE_REFRESH = "Orchestration mode is still on. Use the Workflow tool; see its standing consent section."
MODE_EXIT = (
    "Orchestration mode is off. The Workflow tool's standard opt-in rule applies again."
)
```

Then schedule them:

- Send `MODE_ENTER` a single time, at the moment the mode is activated.
- Send `MODE_REFRESH` only once several user turns have gone by. The example's interval is 10.
- Send `MODE_EXIT` a single time, when the mode is deactivated.

The enter text sets three expectations. Exhaustiveness and correctness outrank speed, the Workflow tool is used on each substantive task at a size matching how the problem naturally divides (not the largest size permitted), and solo work is limited to conversational or trivial turns.

Keep all three messages brief. Their job is to flip the mode and refer the model to the Workflow tool's description, which holds the detailed instructions.